Whether to send the `user.message` first depends on which Python loop a Claude Managed Agents client uses. Opening the stream and then sending is the order for the simple streaming loop. Sending first is needed for a loop that checks the session's history on startup and exits immediately when the latest turn has already finished, which is how the reference custom tool loop behaves.